**Q: Before I call it, what does a successful Claude Tag Get Bundle Target response look like for a Slack channel?**

The example 200 response from this beta Claude API endpoint, for a Bundle attached to a Slack channel, has four fields:

```json
{
  "id": "id",
  "created_at": "2019-12-27T18:11:19.117Z",
  "slack_channel_id": "slack_channel_id",
  "type": "slack_channel"
}
```

`created_at` holds a timestamp, and `type` is `"slack_channel"`. The `id` and `slack_channel_id` values shown are placeholders. This sample covers the channel case only; Get Bundle Target can also return a `BetaClaudeTagSlackWorkspaceBundleTarget` when the Bundle is attached to a Slack workspace, and more target types can be added.